**Q: Filling in a config table for our runbook. What are the stock timeout and retry values on a fresh Anthropic Python client, and what are the knobs called?**

Two rows for your table:

| Behavior | Default | Setting |
|---|---|---|
| Request timeout | 10 minutes | `timeout` |
| Automatic retries | 2 | `max_retries` |

Those defaults apply to an Anthropic Python SDK client that was created without either setting. `timeout` takes a float in seconds or an `anthropic.Timeout` object, so a 20-second limit looks like this:

```python
import anthropic

client = anthropic.Anthropic(timeout=20.0)
```

`max_retries` sets the retry count, and `max_retries=0` disables retrying. A note worth adding to the runbook: the two interact, because a request that times out is retried according to `max_retries`, and the exception for a timeout is `anthropic.APITimeoutError`.